Cost fell and the score slipped in the latest eval round of a Claude app. Knowing why is possible only if a single thing was altered, because two simultaneous changes leave no way to assign either result. For this reason a cost search advances along exactly one axis at a time with the arm frozen, a practice named one lever per round.